**Zoom User OAuth (Authorization Code flow)**

User OAuth, also called the Authorization Code flow, is the Zoom authentication method meant for apps that act on behalf of individual Zoom users. That description comes from the authentication-flows guide in the rest-api skill of the Zoom plugin, a partner-built Claude plugin kept in Anthropic's knowledge-work-plugins GitHub repository. In this flow a person grants the app permission through a consent step, and the app then calls the Zoom REST API with tokens tied to that person.